**Offboarding job: it must end everything between our app and a customer, who may have reconnected since we saved their IDs. What do I send?**

Send `user_profile_id`. For Linked billing in Claude Platform OAuth (beta), a back end unlinks by posting to `https://auth.claude.com/v1/oauth/revoke` with the app's client authentication and one identifier. `user_profile_id` ends every connection of your app on that profile, including one made after you stored your IDs:

```json
{
  "user_profile_id": "uprof_01HV9Z",
  "client_id": "clid_01ABcDeFgHiJkLmNoPqRsTuV",
  "client_assertion_type": "urn:ietf:params:oauth:client-assertion-type:jwt-bearer",
  "client_assertion": "YOUR_CLIENT_ASSERTION_JWT"
}
```

The other identifier, `connection_id` (`ocon_…`), ends only the one connection that it names and is the normal choice when you have it. `user_profile_id` goes in place of `connection_id`.